**Q: I want to list the versions of one skill on Claude Models on Google Cloud (Anthropic managed). Does that fall under the list permission?**

Listing a skill's versions falls under `skills.get`. The IAM permission `skills.list` authorizes `GET /v1/skills`, the route that lists skills. Reads within a particular skill use `skills.get`, which authorizes four routes:

```
GET /v1/skills/{skill_id}
GET /v1/skills/{skill_id}/versions
GET /v1/skills/{skill_id}/versions/{version}
GET /v1/skills/{skill_id}/versions/{version}/content
```

These cover the skill, its versions, one specific version and that version's content. All three predefined roles hold both permissions: Admin (`roles/claude.admin`), User (`roles/claude.user`) and Viewer (`roles/claude.viewer`). With any of them you can list skills and then read a skill down to a version's content.